**I'm new to agents and keep hearing the word "harness." What does Anthropic mean by it, and what is there to design?**

In its April 2026 article "Agent Harness Design: 3 Patterns for Harnessing Claude's Intelligence," Anthropic defines an agent harness as the software scaffolding around a model. It lists four parts: the loop, tools, context management and guardrails. Together these "turn raw intelligence into a working agent."

Agent harness design, in the article's definition, is the practice of deciding what belongs in that scaffolding and, as models improve, what can be taken out. The definition therefore covers two kinds of decision: which pieces to include around the model, and which existing pieces to remove once a more capable model no longer needs them.